After fixing a wrong tunnel ID, a podcast network's engineer finds two Kubernetes Secrets holding connect tokens in the namespace of its Helm-installed Claude Enterprise MCP tunnel. One is the fresh Secret, named `tunnel-connect-` plus a timestamp. The other predates the repair. A third Secret, `mcp-tunnel`, looks like it might be clutter as well.

When a new connect token was stored on Helm during the correction, cleanup includes deleting the old connect token Secret. Its name is the one recorded from `tunnel.connectTokenSecret` before the new Secret was created, so the engineer deletes the Secret with that recorded name.

The `mcp-tunnel` Secret must be kept. On an install with another install name, that name stands in for `mcp-tunnel`. An install whose connect token was already on the correct tunnel's page stored no new token, so this deletion doesn't apply to it.